**`screenshot` and `zoom` when the tree falls short**

`screenshot` and `zoom` are the members that supported models such as `claude-sonnet-5-5` work from when the accessibility tree doesn't describe the content, in the Claude API's browser use tool (`browser_toolset_20260801`). Clicks then go by viewport coordinate. Canvas-rendered interfaces, embedded video or remote-desktop surfaces, heavily virtualized lists and elements inside cross-origin iframes often fall into this group, since they have no useful node. Deciding which frame a coordinate lands in is left to your executor.